The `/schedule` command appears in the description of "Stop babysitting your agents", a Code w/ Claude 2026 session about routines in Claude Code. Routines are presented there as making Claude Code a proactive teammate that reads a repository and opens a pull request. The description said that attendees would leave the session one command away from their first routine, and it named this command:

```
/schedule
```